**Is there an Anthropic example of getting software to enforce a written content policy, and where do I begin with it?**

Yes. Anthropic's claude-cookbooks GitHub repository has a cookbook called "Content policy enforcement with Claude" in the `capabilities/content_moderation/` directory. It shows how to turn a written content policy into rules that a program can enforce. Begin with the notebook `guide.ipynb`. That notebook is fully executed, which means its outputs are already saved in it and you can read the results without running any cells yourself.